The `policy_attestations` parameter of `client.beta.user_profiles.create` (Python SDK) marks a new user profile as eligible for Enterprise Frontier Safeguards (EFS, in beta) in the same call that creates it. On Claude Models on Google Cloud (Google managed), this applies to a new end customer who uses the platform's product and bucket. The call takes the eligibility list's ID and the default workspace's ID, and the profile ID it returns begins with `uprof_`.

```python
client = anthropic.Anthropic()

profile = client.beta.user_profiles.create(
    name="Example Co",
    policy_attestations={
        "efs_edc_20261119": {
            "type": "list",
            "eligibility_list_id": "elst_011CZkZEw1jJdr7oATSiWoB2",
        },
    },
    workspace_id="wrkspc_01JwQvzr7rXLA5AGx3HKfFUJ",
    betas=["platform-efs-attestation-2026-11-05"],
)

print(profile.id)
```